Halfway through a database cleanup, Lena's Model Context Protocol (MCP) server finds rows it should not delete without asking the user first. She was about to open a second channel back to the client just to pose that question.

MCP Tasks, the extension for asynchronous long-running operations, already covers mid-flight questions. When the cleanup runs as a task, her server moves it to the `input_required` status. The client's next `tasks/get` poll returns an `inputRequests` map holding elicitations (requests for user input, such as this confirmation) or other server requests. The client shows the question to the user and sends the answer as `inputResponses` in a `tasks/update` call with the `taskId`. The server acknowledges it and the work can continue.

The whole exchange travels on requests the client makes, so Lena needs neither a second connection nor unsolicited server-to-client messages.